An engineering lead at a tutoring company has to approve a dependency bump for the team's React Native app, which runs live lessons on the Zoom Video SDK. He wants a fixed list of checks before he signs off.

The version-drift guide for React Native in the Video SDK skill of the Zoom plugin (partner-built, in Anthropic's knowledge-work-plugins GitHub repository) supplies one. Because the React Native wrapper, the native Video SDKs and the docs may drift independently, the guide sets out five upgrade steps:

1. Compare the wrapper package version and exported type signatures.
2. Re-check join config/property names and enum constants.
3. Re-test the full lifecycle: init -> join -> media/helper calls -> leave -> cleanup.
4. Re-validate the event types used in app listeners.
5. Re-run smoke tests on both iOS and Android.

A passing run on iPhones alone wouldn't complete the list, since the last step names both platforms.